Doors are about to open, and a volunteer presenter needs to know what goes on the big screen and how the contest starts and stops. In Agent Battle, the Claude Managed Agents Minecraft workshop in Anthropic's anthropics/cwc-workshops repository, she projects the cast view, found at `EVENT_URL/`, where `EVENT_URL` is the event server's address. It shows the join QR code and steps until people start scoring.

To start, she goes to the admin panel at `/admin`, clicks **Open window** and picks a duration. Scores only count while this scoring window is open. During play she has nothing to do, because the board and chat update live. At wrap-up she clicks **Close window**, which freezes the board for the prize ceremony.